Several consultants at an architecture firm also belong to a partner company's Claude organization, and they keep starting work in the wrong one. The office administrator, Noor, has been emailing reminders to switch after signing in.

The admin setting "Require this organization in Claude Desktop" addresses this, and the Compliance API reports it as the boolean `claude_desktop_organization_required` in `GET /v1/compliance/organizations/{organization_id}/settings`. It states whether members who also belong to another organization must switch to this one when they sign in to Claude Desktop. Two limits apply even when the value is true. Device management or another organization's settings can prevent the switch, so some consultants may still land in the partner's organization. The setting also does not stop people from signing in with another account.